**Q: NCR identification fields in claude-for-manufacturing: which are required, which can be null?**

In the plugin's contract for the nonconformance report (NCR), the required identification fields are `contract_version` (integer), `ncr_ref`, `site`, `part_number` / `part_number_verbatim`, `found_by`, `found_at` (a timestamp with zone) and `disposition_pending`. That last one is a boolean that stays true until a disposition is decided elsewhere.

The remaining identification fields are marked "Degrades" and are typed as string or null. They are `part_revision`, the revision the part was found against; `production_wo` / `production_wo_verbatim`, the production work order; `lot_number` / `lot_number_verbatim`, which drives traceability scope; and `operation`, the routing step at which the issue was found.